An equipment-repair assistant answers technicians' questions from long manufacturer manuals that are linked as PDFs. Each question needs a paragraph or two, yet whole manuals land in the prompt and token use is high.

Dynamic filtering in Claude Platform's web fetch tool addresses this. Claude writes and runs code that filters the fetched content before it reaches the context window, keeping what is relevant and discarding the rest. Token consumption drops while response quality is maintained.

The feature is available with Claude 4.6 and later models and with Claude Mythos Preview, and it requires tool version `web_fetch_20260209` or later. It runs on the code execution tool, which the API enables automatically, so the developer does not list that tool. With a model such as `claude-opus-5-6`, this entry in a Python Messages API call is enough:

```python
tools=[{"type": "web_fetch_20260318", "name": "web_fetch"}]
```